`omitted_files` in `files.json` lists the version's files left out of a Compliance API Artifact ZIP, each with `original_path`, `sha256`, `size_bytes` and `mime_type`. It can include the shared files of an Artifact type, which is itself an Artifact holding files used by everything made from it, such as the app that displays every Slides deck. Those can be omitted when another organization owns the type, as Anthropic does for its built-in types, or when the type has access rules the API does not recognize. Any other file the version points to in another Artifact can be omitted too.